**Anthropic Java SDK 0.5.0**

Version 0.5.0 of the Anthropic Java SDK, released on 2025-02-27, brought one API feature and one client feature. The API feature was URL source blocks, which cover both images and PDFs. The client feature allowed a caller to omit the params object, on the condition that the call has no required params.